**Q: My manager asked for a quick summary of what we must get right to offer Enterprise Frontier Safeguards to our customers. What are the main headings?**

Use three. When you offer Enterprise Frontier Safeguards (EFS) to your own customers, called end customers, the requirements address:

1. **Who you can serve** with EFS.
2. **How many user profiles** you need.
3. **Which organization** serves them: an external one, separate from your internal one, or a separate project on Claude Models on Google Cloud (Google managed) or a separate account on Amazon Bedrock.

The first two are set per offering by whether it is classified as promptable or non-promptable. The third applies to both kinds. If your manager also has zero data retention (ZDR) in mind, that has a different starting point: check which end customers are eligible.